A penetration tester has a dozen pieces of exposed code in a client's server and needs a consistent way to describe how hard each one is to get to, and what would count as an improvement.

The Claude Security plugin's Default Attack Surface Reduction stage has Claude classify every candidate, meaning default-reachable code that default functionality does not use, along all four reachability axes:

- **Authentication**: whether an unauthenticated attacker can reach the code.
- **Interaction**: whether reaching it requires any victim action.
- **Configuration gating**: reachable by default, only behind an explicit opt-in, or compiled out.
- **Protocol session state depth**: reachable at the first message, only after negotiation, or only in a deep, established session.

Moving complex code one step along any of these axes is the stage's goal. Making the code unreachable entirely is better.